**Q: I added a `WorktreeCreate` hook in Claude Code just to log things, assuming git would still make the worktree as usual. Is that how it works?**

No, and this matters: `WorktreeCreate` replaces the default git behavior, so it is not a passive notification layered on top of git's normal worktree creation. The hook event fires when a worktree is being created in any of these ways:

- via `--worktree`
- via `isolation: "worktree"`
- for a background session

Its counterpart is `WorktreeRemove`, which fires when a worktree that a `WorktreeCreate` hook created is being removed. Because it applies to worktrees made by such a hook, `WorktreeRemove` is where the matching cleanup logic belongs.